# Scorecard: Results Cox Communications Reported from Its Claude Work

These figures come from Anthropic's case study of Cox Communications, dated June 29, 2026, which covers the company's rebuild of B2B marketing and sales with Claude and Accenture.

| Area | Reported result |
|---|---|
| First year of AI investment | 7x return |
| Marketing speed to market | 55% faster |
| Marketing conversion | Early indication of a 2-point lift |
| Marketing efficiency | 40% higher |
| Cost to validate and enrich a lead | Down 86% |
| Lead accuracy | From 18% to 97% |
| Processing time per lead | Under a minute |
| Seller prep before a call | From hours to minutes |

**Reading the return.** The team of Cox President Mark Greatrex tracked the 7x number deliberately, by building business cases and reading back the ROI. That return and the gains beneath it kept Cox investing while other discretionary work was trimmed.

**Reading the marketing and sales rows.** The conversion lift was described only as an early indication. Cox redeployed the capacity its marketing suite freed toward new growth rather than cutting. The shorter call preparation is credited to SAMI, Cox's Claude-based sales agent.

**Reading the lead rows.** These numbers belong to a validation pipeline in which Claude researches and verifies each sales lead. The pipeline sits on The Cube, Cox's rebuilt data architecture.

**A result outside the table.** Matthew Shorts, who runs the infrastructure organization at Cox, pointed to faster iteration. "You're not doing traditional A/B testing where you do a hundred a year," he said. "You're doing a hundred or more a day, because you've been able to make those changes that much quicker and with less risk."